**How to deploy the Statement Auditor managed agent**

The Statement Auditor is one of the managed-agent templates in Anthropic's GitHub repository anthropics/financial-services. Its job is to audit LP (limited partner) statements that have already been generated, before those statements are distributed. The template is kept in the `statement-auditor` directory under `managed-agent-cookbooks`. That directory is the Managed Agent cookbook for `POST /v1/agents`, and it draws on the same source as the `statement-auditor` Cowork plugin.

1. Work from the `managed-agent-cookbooks/statement-auditor` directory, since the deploy command reaches the script by a relative path.
2. Export two environment variables, `ANTHROPIC_API_KEY` and `NAV_MCP_URL`.
3. Run the deploy script with the slug `statement-auditor`.

```bash
export ANTHROPIC_API_KEY=sk-ant-...
export NAV_MCP_URL=...
../../scripts/deploy-managed-agent.sh statement-auditor
```

According to the README for the cookbooks directory, this script uploads skills, creates leaf workers, and calls `POST /v1/agents` with the resolved config.

4. Open `steering-examples.json` to see example steering events for the agent.

A platform team reviewing the deployment should know which part of the agent connects to outside data. The template divides its work into three tiers, and the only one with a connector is the `reconciler` / Orchestrator tier, which uses the `nav` connector in read-only mode. That tier has four tools, `Read`, `Grep`, `Glob` and `Agent`, and it does not touch untrusted documents.